"Reset for free," the button that uses a Claude limit reset, isn't currently available in Claude Code in the terminal or IDE. A limit reset is an occasional offer that restores usage on eligible plans, and it has to be used from Claude in a browser, Claude Desktop or the mobile apps. Usage limits are shared across the Claude account, so the restored usage applies in Claude Code as well.